A new IT technician at an agricultural research institute is building an inventory of the software its researchers have used. His spreadsheet has one column for programs installed on the institute's machines and another for services that a vendor runs, and he can't decide where Anthropic's research tool belongs.

The Claude Science desktop app goes in the first column. It is client-side software, meaning that the organization installs it and runs it on computers that the organization controls. Anthropic's part is to provide the Claude models that the app calls, so the models can be listed as the vendor-supplied piece. His entry should also record that the standalone app has closed: access ended on December 16, 2026 (January 8, 2027 for Enterprise), and Claude Science is now in Claude.